Kofi joined a private equity firm last week. The associates around him have Claude search their mailboxes from inside Outlook, but his own setup screen says "Your admin needs to grant you access".

In Claude for Outlook, this message has a specific meaning: the organization requires each person to be assigned to Claude, and Kofi is not assigned yet. It differs from "Your admin needs to approve access", which concerns the one-time approval to read the mailbox and offers a link instead.

Kofi selects "Copy request for your admin" and sends the copied text to his Microsoft 365 administrator. Once the administrator assigns him, he selects "I've been assigned". Until then, "Continue without mailbox access" lets him use Claude on the email he has open, and features such as triage, search, and free/busy lookups stay off.